**When I edit a Claude Managed Agents agent in Terraform, is it overwritten? How do I keep a session on the older setup?**

Each change to an agent made through the Anthropic Terraform provider publishes a new version. On the agent resource, such as the beta `anthropic_beta_agent`, the `version` attribute begins at 1 and goes up with every apply that changes the agent.

Which version a session gets depends on how it refers to the agent. A session that gives just the agent's ID uses the latest version. One that names a version alongside the ID stays on that version. To keep a session on a particular setup, have it name that version as well as the ID.